# How to switch models in a Claude chat

A Claude chat is not tied to the model it began with. You can pick a different one at any point in the conversation, using the model selector.

## Steps

1. Look next to the send button, where the name of the current model is shown, and click that name.
2. Choose one of the models listed. To see additional options, click "More models".

## When the new model takes over

The switch takes effect with Claude's next response. If you change the model after the fifth reply in a chat, the sixth reply is the first to come from the model you just chose.

## What you will find in the list on Free, Pro, and Max

Claude Haiku 4.5 is no longer one of the choices on the Free, Pro, and Max plans. As of October 29, 2026, clicking "More models" on these plans does not offer it in chat, Claude Cowork, or Claude Design, and that includes Claude Desktop and Claude Mobile. Claude Haiku 5.5 replaced it on that date, so a Free, Pro, or Max user who wants the successor to Haiku 4.5 should look for Haiku 5.5.

Team and Enterprise plans were not part of that removal, and Haiku 4.5 remains available on them.